A build engineer assembles a description of the output she wants from Claude Code inside a shell script, and the quoting goes wrong. Her first run fails with one message; after a hasty fix that leaves a JSON array as the value, it fails with another.

Both come from checks on the `--json-schema` flag in Claude Code's non-interactive mode. Before Claude Code compiles the value as a JSON Schema, it runs two tests. A value that can't be parsed as JSON is rejected with:

```text
Error: --json-schema is not valid JSON
```

Valid JSON that isn't an object is rejected with:

```text
Error: --json-schema must be a JSON object
```

She needs to pass one parseable JSON object. Schema compilation comes after these checks and has its own message, `Error: --json-schema is not a valid JSON Schema`.